A Ruby developer is building a freight-quote agent on Claude Sonnet 5.6. Customers should see brief notes on what the agent is doing between carrier lookups, and the developer isn't sure whether that also means exposing the reasoning.

The `display` field in the thinking configuration makes that choice. It is named `display_` in Ruby and `Display` in C# and Go. Without it, `thinking` blocks from Claude Sonnet 5.6 contain no text. Two values return text:

| Value | What comes back | Header |
| --- | --- | --- |
| `"updates"` | Only a summary of each progress update | `thinking-display-updates-2026-08-18` beta header required |
| `"summarized"` | Reasoning summaries together with progress updates | That beta header isn't listed as a requirement |

Progress updates are the notes that the model writes between tool calls. For the customer view, `"updates"` with the beta header fits, while `"summarized"` suits a view that should include reasoning.